**Is the beta header alone enough to start compaction?**

*I added `compact-2026-01-12` to my Messages API calls and figured that was the switch. Did I miss a step?*

You need a second piece. The header gives access to threshold compaction (beta), and a `compact_20260112` edit in `context_management.edits` opts the request in. Summarizing begins when input tokens reach the trigger: 150,000 if you leave it out, and never lower than 50,000. This Python SDK call sets it to 80,000:

```python
client = anthropic.Anthropic()
response = client.beta.messages.create(
    betas=["compact-2026-01-12"],
    model="claude-opus-5-6",
    max_tokens=16000,
    messages=[{"role": "user", "content": "Help me plan a migration"}],
    context_management={
        "edits": [
            {
                "type": "compact_20260112",
                "trigger": {"type": "input_tokens", "value": 80000},
            }
        ]
    },
)
```

`max_tokens` also caps the summary, so leave room for a long one.